Credentials play no part in how NVIDIA OpenShell matches a request; it looks at method and path. If the allowed Managed Agents routes had wildcards for their IDs, code in a sandbox could send data to any session it held a credential for, even in another organization. One such gap remains in the claude-quickstarts OpenShell demo: the last two routes keep a wildcard work ID, exposing the heartbeat and stop of other work items (session queue entries) in that environment. For the other IDs, `on-work.sh` fills in `policy.yaml` before creating each sandbox, replacing the placeholders `SESSION_ID` and `ENVIRONMENT_ID`.